One missing number is all the business owner gets asked for when a proposal line cannot be priced, meaning no comparable past job exists in the owner's history and the rate card has nothing for it. Claude leaves that line blank, builds everything else, and writes the total as the priced amount plus the open item, as in the made-up "USD 12,400 + controls integration". This handling of an open price line is prescribed by the proposal-builder skill's output template in Anthropic's Small Business plugin.